**Design note: SDK baseline for a Claude Tag management service**

*Goal.* Build a Python service for a Claude Enterprise organization that configures Claude Tag in Slack channels, sets Bundle instructions and reports on adoption, using the Anthropic Python SDK.

*Required capabilities and the releases that added them.*

- Claude Tag endpoints, for Claude Enterprise organizations, arrived in version 2.3.0 (2026-10-23). Nothing in this service can work on an earlier release.
- Version 2.8.0 (2026-11-10) added `reply_mode` to the Claude Tag Slack channel settings. It also added Claude Tag metrics to the analytics summaries and to the users reports, which the adoption view needs.
- Version 2.9.0 (2026-11-16) added Update Bundle, the operation that sets a Claude Tag Bundle's instructions. From that release the Bundle object also returned its instructions, so the service can show the current text before an edit.
- Generally available (GA) methods for analytics, spend limits and RBAC (role-based access control) came in version 2.4.0 (2026-11-02). The reporting code will use the GA analytics methods.

*Possible later work.* A conversational assistant inside the admin tool could use message threads, which version 2.2.0 added on 2026-10-23, the same day as 2.3.0. Any baseline that covers Claude Tag therefore already includes thread support.

*Decision.* The minimum SDK version is 2.9.0. Version 2.8.0 would cover channel settings and metrics but not the setting or reading of Bundle instructions.